A family office principal is looking at an unlisted manufacturer and wonders what the top of a one-page profile should show when there is no stock symbol. The S&P Global tear-sheet skill's IB/M&A reference, in the GitHub repository anthropics/financial-services, defines the company header as a key-value block of transaction-relevant identifiers: company name (large and bold), ticker and exchange, HQ location, year founded, approximate headcount, market cap or valuation, enterprise value and ownership. Ownership is given as Public, PE-backed with the sponsor named, Family or Other. Market cap applies to public companies, while a private company shows its latest known valuation. For a private business such as this manufacturer, the skill tells Claude to note "Private Company" prominently and to skip ticker and exchange.